**Q: I worry that AI-drafted policy text will read like boilerplate and I won't know where it goes. How does the policy-monitor skill in the ai-governance-legal plugin handle that?**

The drafting standards of the policy-monitor skill in Anthropic's AI Governance plugin address both concerns. They tell Claude to read the actual policy document and match its voice and style. Disclosure language is to be drafted so that the affected party, such as an employee or customer, can read it; legal accuracy alone is not enough.

On placement, the skill says always to name the section that the text should be added to. If the right section doesn't exist in your AI policy, Claude is told to suggest creating it and to draft its header.